# Validation Versus Verification in the `enterprise-devops` Deployment Orchestrator

Anthropic's plugin-dev plugin includes a plugin-structure skill, and that skill's advanced sample plugin, `enterprise-devops`, has an example deployment-orchestrator agent. The agent's process runs Planning, Validation, Execution, Verification and Rollback in that order, and Rollback happens only if needed. Two of the names sound alike, but Validation and Verification sit on opposite sides of Execution and check different things.

| | Validation | Verification |
|---|---|---|
| Position | Phase 2, before execution | Phase 4, after execution |
| Tests | Pre-deployment tests | Smoke tests |
| What is validated | Configurations | Service integration |
| What is checked | Resource availability | Performance metrics |
| Remaining step | Verify environment readiness | Confirm deployment success |

Validation concerns the conditions for deploying: whether the environment is ready, whether resources are available and whether the configurations hold up. Verification concerns the result, and it ends with the agent confirming that the deployment succeeded.

Execution, phase 3, carries checks of its own. While it deploys services in dependency order, the agent monitors health after each stage and validates metrics and logs. Moving to the next stage is conditional on success.

The example agent therefore checks at three points. Before deployment it examines readiness, resources and configuration and runs pre-deployment tests. During deployment it looks at health, metrics and logs stage by stage. After deployment it turns to smoke tests, integration between services and performance metrics. Metrics appear in two of these places, validated together with logs in Execution and checked for performance in Verification.